**Q: Checking my notes: even with Claude agents in place, people at Morgan Stanley still own the outcomes. Correct?**

Correct. Anthropic's December 18, 2026 article said that Morgan Stanley professionals remain accountable for oversight, controls, and outcomes across both businesses using Claude-powered agents. Those are the firm's finance function, where an agent helps controllers investigate mismatched records, and Morgan Stanley Fund Services, which provides back-office operations for hedge funds. The article also looked ahead, saying that shared technology, testing, and monitoring will let teams build on existing agents rather than start from scratch each time.